An auction site has Claude describe each lot, saves the description, and records why the writing ended. After its request was moved to `client.messages.create()` for 1.x of the `anthropic` Python SDK, the code that handles the reply still expects the shape of Text Completions, the removed interface that returned one string in `completion.completion`.

With the Messages API, the reply lives in `message.content`, a list of blocks. The text comes from blocks whose `type` is `"text"`:

```python
description = "".join(b.text for b in message.content if b.type == "text")
reason = message.stop_reason
```

Checks on `stop_reason` mostly survive the port. The values `"stop_sequence"` and `"max_tokens"` carry over from Text Completions. A reply that finishes normally now reports a new value, `"end_turn"`, so the site's bookkeeping has to accept it as a complete description.